**Q: I have `ANTHROPIC_API_KEY` set in my shell while using a Claude SDK's cloud platform client. Am I right that the key isn't supposed to go to the platform's servers?**

A: Correct. Under the Claude SDKs' shared rules in the anthropic-sdk-rust CLAUDE.md, a platform client never sends a first-party credential to the platform's host. The first-party credentials named are `ANTHROPIC_API_KEY`, `ANTHROPIC_AUTH_TOKEN` and a profile.

A related rule covers resources that a platform doesn't serve. Such a resource is either left off the client's type, or it fails with an error that says the platform doesn't serve it.